Before writing a small internal dashboard that shows plugin details, Hana, an IT lead at a publishing house on Claude Enterprise, has to decide which key the dashboard should carry. The Get Plugin Version endpoint of the Claude Plugins API (`GET /v1/organizations/plugins/{plugin_id}/versions/{version}`) accepts two kinds of credential, each with particular scopes, meaning the permissions attached to the key:

- an Admin API key with the `read:plugins` or `read:org_audit` scope, or
- a Compliance Access Key with the `read:compliance_org_data` scope.

The second option carries a condition: `read:compliance_org_data` is accepted only while the Compliance API is enabled. An Admin API key with `read:plugins` is enough for Hana's dashboard. The Plugins API is limited to Claude Enterprise organizations and is unavailable where HIPAA readiness is enabled.